**If I sign a member out through the Claude Admin API, that cuts off everything they have running, doesn't it?**

Not everything. The single Admin API call, announced in beta for Claude Enterprise on November 5, 2026, ends the member's sign-in sessions on every browser and device, and apps like Claude Code have to sign in again. Three things survive it: API keys, cloud sessions that are already running, and scheduled routines. The call also leaves membership intact. The person isn't removed from the organization and can sign in again afterwards.